**My agent has six tools, two of which depend on a service that boots slowly. How do I handle the tool list without losing earlier reasoning?**

With a small, fixed set like yours, declare everything at the start. Claude API models with preserved thinking (Claude Fable 5.2, for example) tie each `thinking` block to the set of `tools` in the conversation that produced it, so rebuilding the list from whatever is online each turn can break the match.

Build the complete `tools` array, all six entries, before the first request. Set `defer_loading: true` on the two that may not be ready, and leave at least one tool non-deferred. Store the array exactly as you sent it and replay that copy on each later request. One exception applies: with the tool search tool in the request, keep unavailable tools out of `tools` until they are available.